**Which Claude API path confirms receipt of a work item?**

To confirm that a particular work item in a self-hosted environment has been received, a request needs two string values: the environment's identifier and the work item's identifier. They go into the URL as `environment_id` and `work_id`, followed by the segment `ack`, and the request uses POST. The result is `POST /v1/environments/{environment_id}/work/{work_id}/ack`, the beta Claude API endpoint named Acknowledge Work. Normally the caller is the ready-made environment worker shipped in the SDKs and CLI.